A nightly batch job at a market research firm sends Claude API requests so fast that operations engineer Noor wants to throttle it separately from the customer-facing app.

Workspace rate limits in the Claude Console do this when the job has its own Workspace, a space that separates API resources by use case. Noor opens the Rate limits page at platform.claude.com/usage/limits and selects the batch Workspace from the Workspace dropdown menu. She clicks "Edit" next to a model to set its limits, and sets a limit for each model tier and limit type by clicking "Edit" beside each option. Organization limits still apply to every request.

If she later wants to lift the throttle, she selects a model, leaves all fields blank in the Edit workspace rate limits modal, and clicks "Save." That resets the Workspace limit to the organization rate limit.